A genealogy site has a Claude agent assemble family-history booklets. The developer's workaround is to ask the agent to paste each finished booklet into its chat reply, then rebuild the file from that text.

Claude Managed Agents, a beta API, offers the files directly. Whatever the agent writes to `/mnt/session/outputs/` can be listed by session ID and downloaded one file at a time with the C# SDK:

```csharp
var files = await client.Beta.Files.List(new() { ScopeID = session.ID, Betas = ["managed-agents-2026-04-01"] });
await foreach (var file in files.Paginate())
{
    if (file.Downloadable != true) continue;
    using var download = await client.Files.Download(file.ID);
    // Read the bytes with await download.ReadAsStream().
}
```

Listing goes through `client.Beta.Files`, while the download goes through `client.Files`. Expect a short lag: a file can take a few seconds to be listed once the session goes idle. If a booklet isn't there on the first attempt, list again.